**Briefing: The Finance Plugin for Close and Audit Teams**

**What it is.** Finance is a Claude plugin listed in the Finance category of the plugin marketplace at claude.com/marketplace/plugins/finance. According to its listing, it streamlines finance and accounting workflows, covering journal entries, reconciliation, financial statements and variance analysis, in order to speed up audit prep and month-end close.

**Developer tier.** The listing shows the Verified tier, which Anthropic gives to plugins from developers whose identity it has verified.

**What is included.** Eight skills come with the plugin: audit-support, close-management, financial-statements, journal-entry, journal-entry-prep, reconciliation, sox-testing and variance-analysis. Three of them are described below.

**Running the close.** Task sequencing, dependencies and status tracking are handled by close-management. Teams use it to plan the close calendar, follow close progress and find blockers.

**Supporting the audit.** SOX 404 refers to the internal controls section of the Sarbanes-Oxley Act. The audit-support skill backs SOX 404 compliance with control testing methodology, sample selection and documentation standards. It comes into play when generating testing workpapers, selecting audit samples or classifying control deficiencies.

**Testing controls.** Sample selections, testing workpapers and control assessments are what sox-testing generates. Its uses include planning quarterly or annual SOX 404 testing and pulling a sample for a control in an area such as revenue, P2P, ITGC or close.

**Caution.** The listing directs that qualified financial professionals review all outputs before use in reporting or filings.